**Q: Our tool backend is single-threaded. Does that rule us out when Claude returns several tool requests at once?**

It doesn't. A Claude API response with multiple `tool_use` blocks tells you which calls Claude wants, and the API prescribes no execution order for them. Running them one after another in the order they appear is a valid approach, as is running them concurrently or combining the two. A plain loop on your single thread is fine, provided the next user message returns one `tool_result` per call.

Two tools are stricter. When the computer use tool or the browser use tool has several of its member calls in one turn, called a batch action, those calls must run sequentially in order, stopping at the first failure.